A participant who declines to continue in a trial and a participant who simply cannot be reached are in different situations. The first has actively withdrawn, while the second may be passively lost to follow-up, though that status is assigned only once every contact attempt has been used up. This active-versus-passive distinction, summarized as "LTFU ≠ Withdrawal," comes from the clinical-trial-protocol skill that Anthropic publishes in its healthcare repository on GitHub.